Which cloud's link to an Anthropic organization covers just one Claude platform? Microsoft Azure is the answer, since linking an Azure subscription reaches Claude in Microsoft Foundry and nothing else. The other two supported clouds get a pair of platforms per link. On Google Cloud the pair is Claude Models on Google Cloud (Google managed) and Claude Models on Google Cloud (Anthropic managed), and on AWS it is Claude Platform on AWS and Amazon Bedrock. The feature behind all three is linked cloud accounts.